**`ToolError` versus a plain exception in a browser toolset member: what does Claude see in each case?**

Both arrive as error results, and the run continues after either. The difference is the text. A `ToolError` shows Claude its message. Any other exception is rendered as `ClassName: message` in Python or `Error: message` in TypeScript.

One exception type behaves differently: `ToolsetUsageError`. Claude reads nothing, and the run stops.

| Raised | Claude reads | The run |
| --- | --- | --- |
| `ToolError` | Its message | Continues |
| `ToolsetUsageError` | Nothing | Stops |
| Anything else | `ClassName: message` or `Error: message` | Continues |

This holds for the browser toolset class, in beta in the Anthropic Python and TypeScript SDKs.